Sending a tool's output later than the next user message is possible in the Claude API for slow custom tools. The call still receives a `tool_result` block in that next message, but the block carries `status: "running"`, and the real output arrives in subsequent messages. The optional feature that allows this pattern is called async tools.